A production supervisor reading a diagnosis of a stalled conveyor notices one possible cause that points to no record, photo, reading or manual page. She wonders whether it should have been left off. The citation rule of the breakdown-diagnosis skill in Anthropic's Claude for Manufacturing plugin says it stays, with a label: "A candidate with no citation is a guess, and is labelled as one." It is not omitted, because an experienced hunch is worth stating. Instead it is marked as reasoning rather than evidence. The skill draws on five evidence sources: close-out notes, the sensor window, maintenance history, photos and the manufacturer's manual. The marking lets the technician know which of those five each candidate came from, and, for an uncited guess, that it came from none of them.